**Design note: planning an AI collaboration unit from Teaching AI Fluency**

This note outlines how an instructor can shape a unit using guidance from Teaching AI Fluency, a course on Claude Academy.

**Two aims.** Students should be able to use the Delegation-Diligence loop, which serves responsible design and decision making. They should also be able to use the Description-Discernment loop, in which they build a cognitive environment, the shared context that lets a person and an AI work well together.

**Available teaching strategies.** For cognitive environment building, the course offers three. Assignments can be designed so that students must interact with AI several times over a period. The instructor can share how they personally collaborate with AI. Students can be encouraged to record the evolution of their interactions.

**Selecting among approaches.** The Description-Discernment lesson asks instructors to reflect on fit from two sides. One side is the students: which approaches best match the learning objectives set for them? The other side is the teacher: which approaches best match personal teaching style and preferences? An instructor who likes to demonstrate in front of a class, for instance, may give more weight to sharing their own process.

**Assessment.** The lesson that follows the Description-Discernment lesson turns to assessing AI Fluency in students. It teaches instructors to apply three types of assessment strategy, based on outcome, on process and on reflection. It also covers creating rubrics that capture the course's 4D competencies.